Tomás pastes old tickets, category descriptions and the new message into one block of text, and even he can't tell where one part ends. The retrieval-augmented (RAG) prompt in the Claude Cookbook guide "Classification with Claude" separates the parts with XML tags. Each retrieved past ticket is written in this shape:

```
<example>
<query>
"ticket text"
</query>
<label>
category
</label>
</example>
```

The examples are joined and placed in this template:

```
You will classify a customer support ticket into one of the following categories:
<categories>
{{categories}}
</categories>
Here is the customer support ticket:
<ticket>
{{ticket}}
</ticket>
Use the following examples to help you classify the query:
<examples>
{{examples}}
</examples>
Respond with just the label of the category between category tags.
```

In Python, `.replace()` fills the three placeholders, and the prompt goes to Claude Haiku 5.5 (`claude-haiku-5-5`). Tomás supplies his own categories and labeled tickets.